Marisol runs the website for a small city museum. Her MCP server has one tool, which searches the museum's public help pages about opening hours and directions. She would rather not make visitors log in just to ask Claude when the galleries close.

Claude supports MCP servers with no sign-in. Such a server runs its tools for anyone who has its URL, so the option fits only if all the tools are safe for anyone on the internet to use. A tool counts as safe when it reads only public data, changes nothing, and costs little to run. If Marisol's search is cheap to run, it meets all three tests and she can skip sign-in, as a public website would.

A later tool that edits exhibit listings would fail the test, and the server would then need an API key or OAuth.